Lowering `max_tokens` is not a way to make a model on the Claude API more frugal. The parameter limits one response, and the model cannot see it, so it has no reason to write less. Any turn that needed more room than the cap allowed is discarded, yet the tokens are still billed. Savings should come from effort, the parameter governing thinking, tool calling, and self-verification, because that setting is visible to the model.